`asyncify` (from `_utils`) and `anyio.to_thread.run_sync` are the two accepted wrappers for certain blocking calls in asynchronous code of the anthropics/anthropic-sdk-python repository. Its REVIEW.md, under "This repository's own rules", says that a blocking subprocess, request-signing or credential-refresh call in an `async def` is reported as Important when it sits outside both of them.